**Q: JSON shape for sending a local PNG to Claude?**

Use an `image` content block with a base64 source, meaning the file's bytes encoded as a text string. In the Claude Messages API, the block goes in a `user` message's `content` list. The Claude Cookbook's vision notebook (published May 8, 2024, Python SDK) places it ahead of the `text` block that holds the question. The block's `source` object has three fields: `type` set to `"base64"`, `media_type` set to `"image/png"`, and `data` holding the encoded string. For its JPEG example, the notebook sets `media_type` to `"image/jpeg"` instead.

```python
import base64

with open("140.png", "rb") as image_file:
    base64_string = base64.b64encode(image_file.read()).decode("utf-8")

message_list = [
    {
        "role": "user",
        "content": [
            {
                "type": "image",
                "source": {
                    "type": "base64",
                    "media_type": "image/png",
                    "data": base64_string,
                },
            },
            {"type": "text", "text": "What speed am I going?"},
        ],
    }
]
```